**How to start an automated MCP Registry release**

Once a repository has a GitHub Actions workflow for publishing its MCP server to the MCP Registry, releasing a version comes down to tagging it in Git and pushing that tag. For version 1.0.0 the commands are:

```bash
git tag v1.0.0
git push origin v1.0.0
```

The push is the event that GitHub Actions responds to, because the workflow declares `tags: ["v*"]` under `on: push:`. The name for this trigger is a version tag. The MCP Registry is still in preview, so breaking changes or data resets may happen before general availability.